**Who writes the instructions that introduce a wine shop's functions?**

A wine shop's pairing assistant is getting a cellar lookup, and its developer has set aside an afternoon to write boilerplate that tells Claude functions exist. The Claude API does that work itself. Whenever a request includes the `tools` parameter, the API builds a special tool use system prompt from the tool definitions, the tool configuration and any system prompt the developer supplied.

The constructed prompt begins with the sentence "In this environment you have access to a set of tools you can use to answer the user's question." After it come, in this order:

1. Formatting instructions
2. The tool definitions in JSON Schema
3. The user's system prompt
4. The tool configuration

The shop's own text about tone and pairing style therefore appears third, after the cellar lookup's schema and before the tool configuration.